A product manager's personal assistant app should show the chat messages he has queued for later, cancel ones he no longer wants, review pinned posts, and save items for reference. His developer habitually adds `:admin` to every Zoom scope, but that does not match these endpoints. The Zoom plugin in Anthropic's knowledge-work-plugins repository lists these Zoom Team Chat granular OAuth scopes with no `:admin` variant:

| Endpoint | Scope |
|---|---|
| List scheduled messages | `team_chat:read:list_scheduled_messages` |
| Delete a scheduled message | `team_chat:delete:scheduled_message` |
| List pinned history messages of channel | `team_chat:read:list_pinned_messages` |
| Perform operations on the message of channel | `team_chat:update:pin_message` |
| List bookmarks | `team_chat:read:list_bookmarks` |
| Add or remove a bookmark | `team_chat:update:bookmark` |

The developer uses these six names exactly as written. One update scope covers both adding and removing a bookmark.